**Q: I got used to hitting `ctrl+l` in Claude Code's fullscreen mode to wipe the transcript view. Now the text stays put. Did I mess up a setting?**

Probably not, since the behavior itself was rolled back. Version 2.1.260 had made `ctrl+l` / `cmd+k` clear the transcript view in fullscreen mode, and Claude Code 2.1.280 (September 22, 2026) reverted that change. With the revert, those keys went back to redrawing the screen. What you're seeing matches 2.1.280: the display is redrawn and the transcript view is not cleared. Running `claude --version` will tell you which release you have installed.